**Lecture notes: following one Claude agent bill, turn by turn**

Suppose an agent on the Claude API has a system prompt, a set of tool definitions and a conversation that gains one turn per step. The default behavior is that each request carries all of it.

*Caching off.* Turn 2 pays the input price for the system prompt, the tools and turn 1. Turn 3 pays for all of that again, plus turn 2. By turn 40 the opening turn has been sent 40 times. Because every step repeats everything before it, the total grows with about the square of the turn count. For that reason prompt caching is switched on ahead of every other cost lever.

*Caching on.* The same content still travels with each request, and only the billing changes:

| Part of the request | Rate |
| --- | --- |
| Prefix already cached | Cache-read rate, a tenth of the input price or less; the exact figure depends on the model |
| Content new in this turn | Cache-write rate, 1.25x the input price |

The cached prefix is also processed faster.

*Why the cache is still there.* An entry lasts 5 minutes by default, and an agent loop fires its turns seconds apart, so most tokens on every turn qualify for the discount. If a person waits between turns, count the gaps between requests before choosing a duration.

*What it added up to.* Anthropic priced its DeepResearch Bench II runs both ways. Those runs took 89% to 93% of their input tokens from the cache. A task on Claude Fable 5.1 fell from $40.58 USD to $5.64 USD, and on Claude Sonnet 5.5 from $5.13 USD to $1.05 USD. On SWE-bench Pro at default effort, going uncached cost 3.3x on Claude Opus 5.5 and 3.1x on Claude Sonnet 5.5. All of these numbers are internal and directional.